**Is there any official guidance on keeping a Claude Code plugin tidy, or does everyone just make it up?**

There is. The plugin-dev plugin in the GitHub repository anthropics/claude-plugins-official includes a skill called plugin-structure, and one of its reference files, `component-patterns.md`, covers ways to organize a plugin's components, such as its commands, agents, skills, hooks and scripts. That file closes with a set of best practices for organizing those components. They fall into five areas: naming, organization, scalability, maintainability and performance. Each area holds three short recommendations, so the full list is fifteen points. The file's path in the repository is `plugins/plugin-dev/skills/plugin-structure/references/component-patterns.md`.